**Button styling for an MCP App in Claude: which tokens? I'd guess primary background with primary text.**

The example button in Claude's MCP App design guidelines uses the inverse pair instead. It draws on host tokens, the CSS custom properties that the host client supplies:

```css
.button {
  background: var(--color-background-inverse);
  color: var(--color-text-inverse);
  font-weight: var(--font-weight-semibold);
  border-radius: var(--border-radius-md);
}
```

In light mode, that puts `#FFFFFF` text on a `#141413` background. In dark mode, the tokens switch to `#141413` text on `#FAF9F5`. The label is semibold (weight `600`), and the corners use the medium radius of `8px`.